Course listings at a university change every week, and the Claude-powered advising bot searches that live index to answer students. A developer about to collect test questions wonders whether the expected answers will still be right next term.

The worry should be raised at the very start of eval design. A Claude flow that relies on live external state, such as a database, a search index or a customer's private documents, needs fixtures (fixed test data) or a test instance for its eval to be reproducible. Whether those exist shapes everything downstream, so she asks now whether a frozen copy or test version of the index is available. If the flow cannot be run reproducibly because the state has since changed, the fallback is to stub the search tool, optionally replay canned results, and grade tool calls and response text.